The Message Batches API gained support in the Anthropic Ruby SDK (anthropic-sdk-ruby) with version 0.1.0-alpha.1, dated 2025-04-08. That alpha release listed two related additions among its API features: the message batches API itself and the message batch delete endpoint. From that version on, Ruby code could work with message batches through the SDK, and it could also delete a batch.